Findings come first and fixes come only on request: an audited spreadsheet is to stay unchanged unless Claude has asked before altering it. The findings table has a Suggested Fix column, but making the change in the workbook waits for a request. This rule is set by audit-xls, a spreadsheet-auditing skill in Anthropic's GitHub repository anthropics/financial-services, inside the earnings-reviewer agent plugin.